A research associate modeling a retailer runs into four oddities. The income statement has no depreciation line, a large amount is labeled only "Other," last year's numbers were revised, and the company's year ends in January.

Each case has a rule in the SEC Filings Data Extraction Reference, a file of the 3-statement-model skill in Anthropic's anthropics/financial-services repository. When depreciation and amortization (D&A) is embedded in COGS or SG&A, it is pulled from the cash flow statement. When "Other" line items are material, the notes are checked for a breakdown. When there are restatements, the restated figures are used and the fact is noted in assumptions. When the fiscal year differs from the calendar year, the data is labeled with the fiscal year end, for example FYE Jan 2025.

The associate applies all four rules while extracting the retailer's data.